Telling a new Claude Managed Agents (beta) session which agent to run can be done with a bare identifier or with a structured object. In the Anthropic Java SDK, the short route hands the session builder the ID of an existing agent, written `.agent(agent.id())`. Code that prefers a typed value builds one with `BetaManagedAgentsAgentParams.builder()...build()`, using this import:

```java
import com.anthropic.models.beta.sessions.BetaManagedAgentsAgentParams;
```

Either way the agent must exist first, having been made with `client.beta().agents().create()`.